Type-inference problems, large files and date columns each have a matching argument when an Excel file is read into Python. `pd.read_excel('file.xlsx', dtype={'id': str})` fixes the data type, `pd.read_excel('file.xlsx', usecols=['A', 'C', 'E'])` limits the read to specific columns, and `pd.read_excel('file.xlsx', parse_dates=['date_column'])` handles dates. Analysis, bulk operations and simple export are jobs for pandas, whereas complex formatting, formulas and Excel-specific features go to openpyxl. That division of labor and the three reading tips are best practices from the xlsx skill in the excel-demo of anthropics/claude-agent-sdk-demos.